**Q: I'm new to this, so bear with me. If I add the Runway Dev plugin to Claude, I can just ask for a video and the plugin will generate it for me, right?**

No, the Runway Dev plugin does not generate the media. Its listing in the Claude marketplace states the limitation directly: the plugin provides integration guidance and account-management tools, and "Media generation runs through the Runway API in your application." So the video gets made when the app you are building calls Runway's API. The plugin helps your coding agent write that integration and inspect or manage things in your account, such as the models your project can use.

There is a second condition as well. You need a Runway Dev account to access project resources.